If an upload to the Claude Files API from Ruby ends up containing just a filename as its text, the path was probably passed as an ordinary string. The Anthropic Ruby SDK (1.64.0 or later for the non-beta `client.files`) uploads a `String` as content and doesn't read it as a location on disk. The fix is to mark the value as a path with `Pathname` before it reaches `client.files.upload`:

```ruby
require "pathname"

path = Pathname("report.pdf")
client.files.upload(file: Anthropic::FilePart.new(path, content_type: "application/pdf"))
```